A graduate student on a subscription wants a shorter, cheaper attempt at his combinatorics problem: fewer rounds, and fewer questions in the later rounds. He wonders how to say so without the numbers being mistaken for part of his problem.

The `/math-proof:siege` skill, from the math-proof plugin for Claude Code, reads settings only at the start of the invoking message. A token there counts as a setting when it has the form NAME=value, where NAME is a word of two or more capital letters and underscores and value is a whole number. DIR, the run directory, takes a path instead, quoted if it contains spaces. He therefore puts the settings ahead of the problem:

```
/math-proof:siege MAX_ROUNDS=8 WAVE_DEEP=6 <problem statement>
```

Had he placed them after the problem began, they would have been read as problem text.